# How to create a custom GitHub App by hand for the Claude Code Action

The Claude Code Action (`anthropics/claude-code-action`) is a GitHub Action that lets Claude answer questions and implement code changes on pull requests and issues. Its setup guide, `docs/setup.md`, describes manual creation of a custom GitHub App as "Option 2", intended for users who prefer to configure the app by hand or who need custom permissions. The procedure has five steps.

**1. Create the app.** For a personal app, open https://github.com/settings/apps; for an organization, open the organization's settings. Click "New GitHub App" and grant these minimum repository permissions:

- Contents: Read & Write
- Issues: Read & Write
- Pull requests: Read & Write

Account permissions are not required. Set "Where can this GitHub App be installed?" to your preference, then create the app.

**2. Generate a private key.** Scroll down to "Private keys", click "Generate a private key" and download the `.pem` file. Keep this file secure.

**3. Install the app.** On the app's settings page, click "Install App" and select the repositories where you want to use Claude.

**4. Store the app credentials.** In the repository, go to Settings → Secrets and variables → Actions and add two secrets. `APP_ID` holds the GitHub App's ID, which appears in the app settings. `APP_PRIVATE_KEY` holds the contents of the `.pem` file downloaded in step 2.

**5. Update the workflow.** Change the workflow so that it generates a token from the custom app and hands that token to the Claude Code Action step.